# Contents of each `anthropic.messages.create` server span in a weather example

`anthropic.messages.create` server spans group the steps that the Claude API performs for one Messages request. An example OpenTelemetry trace of the Anthropic SDK's tool runner, the helper that runs your tools, has two of them. The first holds, in order:

1. `anthropic.model_request`
2. `anthropic.tool_use web_search`
3. another `anthropic.model_request`, where the model asks to use the custom `get_weather` tool, which ends the request

The second server span belongs to the request that delivers the tool result. Its single `anthropic.model_request` produces the final answer.